**Google Cloud supports Mythos models for data residency, so Claude Mythos Preview should be covered too, shouldn't it?**

That assumption doesn't hold. Claude Models on Google Cloud (Anthropic managed) lists Claude Mythos 5.2, Mythos 5.1 and Mythos 5 for data residency through the Messages API, but Claude Mythos Preview is absent from its list. Claude Platform on AWS leaves it out as well, along with every other Mythos model.

The one platform that lists Claude Mythos Preview (`claude-mythos-preview`) for data residency is the first-party Claude API. There you can choose where inference runs with `inference_geo`, set to `"us"` or `"global"`, in both the Messages API and Claude Managed Agents.